**An older entry that says `ProposeGoal`**

An administrator of a third-party Claude Desktop deployment who finds `ProposeGoal` in `disabledBuiltinTools` or `builtinToolPolicy` is looking at the tool's earlier name. The app continues to accept such entries. The name that these two settings have used since v6.6395.0, released on 2026-11-17, is `SetGoal`.